**Nimbus Land: a briefing on the plugin**

Nimbus Land is a plugin on the Claude marketplace, listed at claude.com/marketplace/plugins/nimbus-land. Its subject is deployment, which here means putting a piece of work online.

*The request.* The listing gives one sentence for a user to say to Claude: "Deploy this to Nimbus Land".

*What can be deployed.* Three kinds of work are named in the listing: an artifact, a page or a project belonging to the user.

*What Claude does.* According to the listing, Claude first puts the work online. After that it checks the deployed work, debugs it and configures it, so the job described continues past the moment of publishing.

*What the plugin contains.* The listing names three parts:

1. The Nimbus Land connector.
2. A skill, whose role is to tell Claude how to use that connector.
3. A card that shows each deploy as it happens.

*A condition on the card.* The third part is tied to one product: the listing describes the card as appearing in Claude Code. It attaches no such condition to the connector or to the skill.